**Headers for the pause deployment call?**

The Claude API's Pause Deployment endpoint (`POST /v1/deployments/{deployment_id}/pause`, part of the Managed Agents beta) lists three headers, all optional: `anthropic-version` is a string, `anthropic-beta` is an array of beta names, and `anthropic-workspace-id` is a string.

Anthropic's example requests for the Claude API, Claude Platform on AWS and Google Cloud (Anthropic managed) all send these two values:

```
anthropic-version: 2026-10-21
anthropic-beta: managed-agents-2026-04-01
```

Of those three examples, only the Claude Platform on AWS one sends `anthropic-workspace-id`. Authentication comes on top of these headers; against `api.anthropic.com`, the example uses `Authorization: Bearer $ANTHROPIC_API_KEY`.